**`sensitivity_labels` is independent of `content` in Inference hooks**

`sensitivity_labels`, the Microsoft Purview label report in an Inference hooks file frame, doesn't depend on whether `content` holds the file. A file frame is the request sent to a Claude Enterprise organization's AI security server for an upload that a beta file check covers. The server can therefore decide from labels alone. When `content` has the type `not_sent`, the server decides from the rest of the frame, by its own policy.

```json
"sensitivity_labels": { "type": "found", "labels": [] },
"content": { "type": "not_sent", "reason": "not_enabled" }
```